**Compaction block signature**

The compaction block, which holds the summary produced by server-side compaction in the Claude API (beta, header `compact-2026-09-04`), includes a signature. Because of that signature, the API rejects a block that has been changed. The block has to be sent back exactly as it came. In Python, that means placing `summary.content` from the summary response directly into the assistant message:

```python
{"role": "assistant", "content": summary.content}
```